Five verbs, five codes: that was the plan of a developer at a bakery franchise, who made up a new number for "renewed" so that it would differ from "changed". The records are `org_security_control_attestation_updated` activities from Anthropic's Compliance API, each reporting an operation on an attestation, a person's statement about a security control.

No invented number is needed. Anthropic's mapping to the Entity Management class of the Open Cybersecurity Schema Framework (OCSF) 1.6.0 uses four `activity_id` values for the five known `action` values:

| `action` | `activity_id` |
| --- | --- |
| `attested` | `1` (Create) |
| `changed` | `3` (Update) |
| `renewed` | `3` (Update) |
| `cleared` | `4` (Delete) |
| `lapsed` | `11` (Deactivate) |

Since `changed` and `renewed` both become `3`, copy `action` unchanged into `unmapped.action` and filter on that field to tell the two apart.